**Q: I assume `ip-clause-review` measures a contract against our team's own profile rather than a generic checklist. Correct?**

Correct. In the ip-legal plugin of anthropics/claude-for-legal, the `ip-clause-review` skill reviews an agreement's IP clauses against the practice profile, a file stored at `~/.claude/plugins/config/claude-for-legal/ip-legal/CLAUDE.md`. Four kinds of problem get flagged: assignment gaps, ownership ambiguity, license-scope issues, and problems with IP warranties or indemnities. The result is a memo of findings for each clause, prioritized by risk. Suggested redline language, meaning proposed replacement wording, is included where appropriate.